**Beginner question, sorry. I assumed that an encryption key and "store nothing" would stack nicely. Why does Claude Platform make me retain data to use my own key?**

The two features act on different things. A customer-managed encryption key (CMEK) encrypts data that is stored. Under legacy zero data retention (Legacy ZDR) on Claude Platform, Anthropic doesn't store your prompts or responses, so the stored data that the key is meant to encrypt isn't there. That's why a Legacy ZDR workspace can't have a key attached.

A key works in a workspace with Standard data retention (30 days). It also works with Enterprise Frontier Safeguards (EFS, in beta), where Anthropic encrypts your Sealed Safety Data under your key before writing it to your bucket. After you attach a key, you can't turn off retention for that workspace.